Tomás runs a price-monitoring agent that calls retailer APIs and reads product files all session. When he inspects the conversation, nearly all of it is raw responses and file contents that the agent could request again at any time. Token use climbs with every call.

According to the Claude Cookbook on context engineering, published March 20, 2026, `clear_tool_uses` is the way to cap this in-session token growth. It applies when an agent's context is dominated by large, re-fetchable tool results, with file reads and API responses as typical examples.

`clear_tool_uses` performs tool-result clearing, part of context editing in Anthropic's API. Old results are dropped, while the record that each call happened stays. It addresses growth within a session; findings that Tomás needs tomorrow are a job for the memory tool. He should test clearing configurations against his agent's own tool-use pattern.